**Question from a PM-turned-builder:** Each Friday I paste a few questions into our Claude-powered FAQ helper and rate the replies by feel. Does that count as an eval for hill-climbing?

**Answer:** It doesn't. Hill-climbing is a loop of running an eval, changing the app and rerunning, so the `/claude-api hillclimb` flow needs a script. Specifically, it needs a program that you launch from the command line, that exercises the app against a fixed set of prompts, and that prints a score. Before iterating, you also need two practical details: the exact command that runs it, and the location where it writes its per-case results. If no such script exists, create one first with `/claude-api build-eval`.